# How to map verified domains to identity providers with the Compliance API

Two settings in the effective organization settings response, `verified_domains` and `identity_providers`, together show how each email domain routes single sign-on (SSO) to an identity provider (IdP) connection.

**1. Use a key that is not restricted to a single organization.** Both settings are returned only to such API keys. Both describe the parent organization and are identical for every organization under it, so one request per parent is enough.

**2. Save the response.**

```bash
curl https://api.anthropic.com/v1/compliance/organizations/$ORGANIZATION_ID/settings \
    -H 'anthropic-version: 2026-10-21' \
    -H "Authorization: Bearer $ANTHROPIC_COMPLIANCE_API_KEY" > settings.json
```

**3. Join the lists in Python.**

```python
import json

settings = {s["name"]: s["value"] for s in json.load(open("settings.json"))["settings"]}
idps = {i["id"]: i for i in settings["identity_providers"]}

for d in settings["verified_domains"]:
    usable = [c for c in d["idp_connection_ids"] if idps[c]["sso_enabled"]]
    print(d["domain"], usable, d["sso_claude_ai_enforced"], d["sso_console_enforced"])
```

**4. Read the output.** Each domain entry carries `domain`, `idp_connection_ids` and two enforcement flags. `sso_claude_ai_enforced` says whether an email address on that domain must use SSO to sign in to Claude.ai, and `sso_console_enforced` says the same for the Claude Console. The IDs in `idp_connection_ids` appear in the order they were added to the domain, and the array is empty when the domain routes to no connection. Every ID matches an `id` in `identity_providers`. The script filters on `sso_enabled` because a connection is usable only while its SSO is enabled.

`identity_providers` lists connections oldest first. Besides `id` and `sso_enabled`, each entry has `directory_sync_enabled`, `shown_at_sign_in` and `sso_restricted_to_scim_directory_members`.